**Q: What URL do I call to create a Workspace if my Claude organization is on Google Cloud, Anthropic managed?**

Send the request to this address:

```
https://claude.googleapis.com/v1/projects/$ANTHROPIC_GOOGLE_CLOUD_PROJECT/locations/global/claudeOrganization/invoke/v1/organizations/workspaces
```

That is the Google Cloud (Anthropic managed) form of the Claude API's Create Workspace endpoint, which the API reference lists among its beta organization endpoints as `POST /v1/organizations/workspaces`. Set the environment variable `ANTHROPIC_GOOGLE_CLOUD_PROJECT` to your Google Cloud project so the shell fills it into the path. The method is still POST, and the request carries a JSON body that includes `name`, the Workspace's name of 1 to 255 characters.